**`"!pr/authors"` on pull requests from forks and outside contributors**

`"!pr/authors"` appears in rules of the Claude Approvals policy file, `.claude/approvals.yml`, where it goes with a seat that excludes authors. On a pull request from a fork or an outside contributor, a maintainer can approve to fill that seat, provided the maintainer isn't a known author of the change. Maintainer here means someone with write access to the repository. If the **Claude Approvals** check is titled **Cannot tell who wrote this change**, its summary lists the steps to take.